Whether a Claude Managed Agents session completes its work or ends because of an error, a subscribed webhook endpoint gets the same `data.type`: `session.status_terminated`. The word "terminated" may suggest failure, but the event marks either kind of ending. With the Python SDK, where `event` is what `client.beta.webhooks.unwrap()` returned after verifying the signature, the follow-up is to retrieve the session:

```python
data = event.data
if data.type == "session.status_terminated":
    session = client.beta.sessions.retrieve(data.session_id)
```